An engineering manager checks how much one API key cost last month and gets a suspiciously small number, although a build service uses that key all day.

She filtered the Claude API's beta Get Cost By Dimension endpoint, `GET /v1/organizations/analytics/cost`, with `actor_ids[]`. That filter selects usage attributed to specific identities by tagged ID: `user_...`, `svac_...` for a service account, or `apikey_...`. An `apikey_` entry matches only usage attributed to the key itself. Usage on that key that is attributed to a user or a service account doesn't match.

To see every request that the key authenticated, she switches filters:

```
actor_ids[]=apikey_...      (only usage attributed to the key itself)
api_key_ids[]=apikey_...    (every request the key authenticated)
```

`actor_ids[]` remains the right choice for a particular person or service account, and `group_by[]=actor` breaks out per-identity values.